**`getTickets` and `createTickets` (Zoom Events API)**

`getTickets` and `createTickets` are the operation IDs of the two Zoom Events API calls on an event's ticket collection. They share a path and differ by HTTP method: `getTickets` uses GET and lists the tickets, while `createTickets` uses POST and creates tickets. The placeholder `{eventId}` identifies the event. Both appear under the Tickets tag in the Events reference of the partner-built Zoom plugin for Claude.

```
GET  /zoom_events/events/{eventId}/tickets
POST /zoom_events/events/{eventId}/tickets
```